With async tools, a slow custom tool no longer has to stall a Claude API agent. The application answers the tool's call right away, without waiting for the tool to complete, and Claude continues working while the tool is still running. The feature concerns custom tools, meaning those the application defines and runs, and it is one of the options for reducing the delay that slow tools add to an agent loop.